**Runbook: trusting a private CA in a Docker Compose install of self-hosted Claude Managed Agents**

Follow this runbook when your own certificate authority (CA) signed the certificate of a Model Context Protocol (MCP) host that your agents need for tools. Save the authority's certificate as `ca.pem`. The server must receive it before you allow the host and apply that change.

**Check `.env` first.** When `SSL_CERT_FILE` already has a value, add the certificate to the file it names. When it has none, mount the certificate in the server's container as follows.

1. Place `ca.pem` next to `docker-compose.yml` and make it readable:

   ```bash
   chmod go+r ca.pem
   ```

2. Uncomment the mount to `/etc/cma-server/ca.pem` in `docker-compose.yml`. A `cma-server` service that has its own `volumes:` list needs the mount in that list too.

3. Add this line to `.env`:

   ```bash
   SSL_CERT_FILE=/etc/cma-server/ca.pem
   ```

4. Open a terminal in which no `ANTHROPIC_`, `CMA_`, `SSL_CERT_`, or proxy variables are set, and recreate the service:

   ```bash
   docker compose up -d --force-recreate cma-server
   ```

   Keep the `COMPOSE_FILE` value or the `-f` options that started the stack.

**Then allow the host.** Add it to `mcp.allowed_hostnames` in the settings file and apply the change.

**If the MCP server uses OAuth,** store its tokens in an `mcp_oauth` vault credential. The server accepts one only with an encryption key or a secret manager in place, and the Docker Compose install sets the encryption key, as does the Kubernetes install.